`max_tokens`, a required parameter of `client.messages.create()` in the Anthropic Python SDK, is a safety limit on response length. It is not a target. With the model `claude-haiku-4-5`, used in Claude Academy's "Building with the Claude API" course, Claude writes what it thinks is appropriate and makes no attempt to reach the number. If the output does hit the maximum, generation stops: at `max_tokens=1000`, Claude ends after 1000 tokens even if it has more to say.

```python
from anthropic import Anthropic

client = Anthropic()

message = client.messages.create(
    model="claude-haiku-4-5",
    max_tokens=1000,
    messages=[{"role": "user", "content": "What is quantum computing?"}]
)
```